A deputy general counsel at a manufacturer is reviewing a colleague's inquiry and keeps asking what was left out, who was spoken to, and which records never arrived.

Two sections of the memo template in the internal-investigation skill, part of the employment-legal plugin in Anthropic's claude-for-legal repository, answer those questions. Background and Scope states the triggering event, lists each issue from the investigation log as a numbered allegation, and names anything explicitly out of scope along with the reason. It gives two date ranges: when the conduct allegedly happened and when the investigation ran.

Methodology has a table of interviews conducted, with columns for witness, role, date and notes. It summarizes the document categories reviewed with volume and date range, lists other sources such as policies and HR records, and records limitations, including sources requested but not obtained.